A Claude Code user who corrects Claude once should generally leave `CLAUDE.md` alone, since problems that show up a single time tend to be one-offs. If the same correction is needed again, it is worth recording in that file, which Claude Code sends with every turn. Writing it down immediately after that session is recommended, because the fix is still fresh and needs only about a minute. Waiting for the repeat before adding a note is known as the "two strikes" rule.